In code review for a market-research assistant built on Claude Managed Agents, a teammate proposes searching each 429's text for the words "usage limits". The goal is to stop retrying once the organization's monthly spend cap is reached and to keep retrying otherwise.

The reviewer should decline. A rate limit and the spend cap both arrive as a 429 `rate_limit_error`. The Messages API marks the spend cap with the error code `enforced_spend_limit_reached` in `error.details.error_code`, but Claude Managed Agents and other APIs that return this 429 do not add that code. On those APIs only the `message` tells the two causes apart, and code should not match on it.

The safe design puts a ceiling on retries after any 429. A spend-cap 429 keeps failing until access resumes, so an unlimited loop would repeat the same failure. With a fixed number of attempts, the assistant gives up and reports the error in both cases.